**Where does Claude Code record a plugin I install just for myself? I see two "for you" options and can't tell them apart.**

The two options differ in reach and in the file they write to. User scope ("Install for you") enables the plugin for you in every project on the machine, and Claude Code adds its entry to `enabledPlugins` in `~/.claude/settings.json`. Local scope ("Install for you, in this repo only") enables it for you only in the repository you're in, and the entry lands in `.claude/settings.local.json`. Pick user scope for a tool you want everywhere on that computer, and local scope for something that only makes sense in one codebase and that you're enabling for yourself rather than for collaborators.